`supplier-escape-to-alternate-source`, a skill in the Claude for Manufacturing plugin that prepares a request for quote for an alternate supplier, degrades rather than fails when certain inputs are missing. Without the standard quality clause set, Claude lists the clauses found on the current part record and flags that set as unverified. Where no drawing exists, as with a commodity or catalog item, it switches to a specification-based request rather than blocking.